**`The following domains are not accessible to our user agent`**

This message comes from the API while Claude Code is running a web search, and it lists the sites involved. The fix uses that list directly: ask Claude to search again without the sites that the message names. The recovery is the same in the Claude Code CLI, the Desktop app and cloud sessions.